**Getting a 400 when I set `efs_edc_20261119` on a user profile. What should I look at?**

Four things produce a `400` when you mark an end customer as eligible for zero data retention (ZDR) through `POST /v1/user_profiles/{id}`:

- The request lacks the beta header, `platform-efs-attestation-2026-11-05`.
- The `elst_` ID isn't a published version of Anthropic's eligibility list, or that version has been retired.
- Your organization has no access to the eligibility list.
- You sent `{"type": "policy"}`, but your organization has to name a list version.

For a retired version, match the customer against the newest version and mark them with that version's ID.